**I'm writing an MCP client, and I figured I'd paste the tool argument straight into the header. Is that okay?**

No. SEP-2243, the Model Context Protocol proposal on HTTP header standardization for the Streamable HTTP transport (created 2026-02-04, status Final), says clients MUST encode a parameter value before it goes into an HTTP header. These are the `Mcp-Param-{Name}` headers, which mirror tool parameters that a server has annotated with `x-mcp-header` in the tool's `inputSchema`.

The encoding requirement has two purposes: safe transmission and prevention of injection attacks. Safe plain ASCII such as `us-west1` passes through unchanged, while unsafe values, such as a string containing a newline, are Base64-encoded. SEP-2243 is a historical record, and the current MCP specification holds the authoritative requirements.